`stop_reason: "tool_use"` ends a Claude API response in which the model has called a tool it found through the tool search tool. For example, `claude-opus-5-6` searches the catalog, discovers the deferred tool `get_weather` (one marked `defer_loading: true`), and calls it. The developer's code then runs `get_weather` and sends back a `tool_result`, following the same procedure as for any normal tool call.